Hoping to sidestep errors caused by rewritten history, a team building a grant-writing assistant on Claude Haiku 5.5 considers moving from the Claude API to a cloud provider. Moving is no substitute for append-only code. The prefix check, which compares the content before each returned thinking block, is marked stable on the Claude API, Claude Platform on AWS, Amazon Bedrock, Amazon Bedrock (bedrock-runtime), Microsoft Foundry, Claude Models on Google Cloud (Anthropic managed), and Claude Models on Google Cloud (Google managed).

What can differ is the error. For Claude Haiku 5.5, a model with a possible 400 error, the error on Amazon Bedrock applies to AWS accounts that first used Claude on Bedrock on or after August 31, 2026. On Google managed, the same date applies to Google Cloud projects.